A backend engineer maintains a recipe-book assistant built on Claude with Amazon Bedrock. After a teammate changed how PDFs are sent, her display code, written to expect nothing but text, started receiving extra structured pieces in each reply.

The teammate had enabled Claude's citations feature by adding `"citations": {"enabled": True}` to the `document` dictionary that describes the PDF. With citations on, the response structure changes significantly. Rather than plain text alone, Claude returns multiple parts of two kinds. Text parts carry the regular response content. Citations content parts are structured data that maps statements back to locations in the source document.

Her code therefore needs to handle both kinds: show the text parts as the answer, and use the citations content parts to tell cooks where in the recipe book each statement is supported.